Proposal evaluators are usually required to reject a missed requirement and are not allowed to overlook it, according to the drafting reference of Anthropic's grant-rfp-writer skill (Small Business plugin). The requirement that slips through is the one nobody gave a row in a tracking table. The skill's answer is the compliance matrix, where each solicitation requirement is tied to the response section answering it and always carries a status:

```
Req    Source        Requirement                     Answered in    Status
L-3.2  Sec L p.14    Past performance, 3 refs        Vol I §3       Draft
M-2    Sec M p.19    Key personnel resumes           Vol I §4       Missing 1
```